Higher rate limits for million-token context on the Claude API were announced on August 26, 2025. The increase applied to a capability that had launched in beta two weeks earlier, on August 12, 2025, on both the Claude API and Amazon Bedrock. That capability was the 1M token context window, and the model named in both announcements was Claude Sonnet 4.